**Worked example: a shared skill turning on and off in the Claude Compliance API feed**

Priya shares an eligible skill with a group that Tom belongs to, and the skill is turned on for Tom without his action. The feed at GET `/v1/compliance/activities` records this as `claude_skill_auto_enabled` (object `ClaudeSkillAutoEnabled`). The samples below omit `actor` and use placeholder values.

```json
{
  "type": "claude_skill_auto_enabled",
  "trigger": "share",
  "user_id": "<Tom>",
  "shared_by_user_id": "<Priya>",
  "shared_via": "group",
  "skill_name": "<name>"
}
```

Here `user_id` is the member who received the skill. The required `trigger` states the cause. Its value "share" covers sharing by another member, directly or through a group, and its only other value is "unspecified". `shared_via` is "group" because Priya shared with a group. A share with Tom himself would give "direct", and "unspecified" is also allowed. The activity can further include `shared_at`, a date-time for when the skill was shared with the member or their group, and the optional `skill_id` and `skill_version` of the skill that was turned on.

Later the skill is turned off for Tom automatically, which produces the counterpart activity, `claude_skill_auto_disabled` (object `ClaudeSkillAutoDisabled`):

```json
{
  "type": "claude_skill_auto_disabled",
  "reason": "content_changed",
  "user_id": "<Tom>",
  "shared_by_user_id": "<Priya>",
  "skill_name": "<name>"
}
```

This type requires `actor`, `reason` and `user_id`, and it applies only to a skill that had been enabled automatically and was then disabled by something other than the member. `skill_id`, `skill_name` and `shared_by_user_id` are optional. This sample has no `skill_version`, which happens when the version Tom held just before the change is not known.